Anthropic Human Review starts in a different state depending on the kind of Claude Platform workspace. It is on by default for new workspaces that use Anthropic-managed storage, which means a small, specialized Anthropic team can review what automated safety monitoring finds there. In workspaces that use Enterprise Frontier Safeguards, where the organization does its own review, it is always off.